**Can I count `user` messages in a remote transcript as things a human typed?**

*I'm building a report of prompts per employee from cloud Cowork sessions in the Compliance API.*

That count could be wrong. In the Compliance API's remote session transcripts, which cover Claude Enterprise sessions such as cloud Cowork sessions and Claude Tag sessions started in Slack (beta), not every `user` message is from a person. Attributing all of them to an employee can overstate what that person wrote.

There is a gap in the other direction too. Remote transcripts don't include every message that Claude received, so you shouldn't present one as a complete record of Claude's input during the session.